Freelance photographers on a booking marketplace have requested a blank invoice they can print. The marketplace's lone developer would rather not lay one out by hand.

The PDF Agent Skill fits: it is a pre-built Skill, managed by Anthropic, that generates PDF documents. A Claude Messages API request selects it with `skill_id` set to `"pdf"` in `container.skills`. Code execution is required for Skills, so the request also enables the code execution tool and uses a model that supports it. The Python SDK call is:

```python
response = client.messages.create(
    model="claude-opus-5-6",
    max_tokens=16000,
    container={
        "skills": [{"type": "anthropic", "skill_id": "pdf", "version": "latest"}]
    },
    messages=[
        {
            "role": "user",
            "content": "Generate a PDF invoice template",
        }
    ],
    tools=[{"type": "code_execution_20260521", "name": "code_execution"}],
)
```

`"latest"` selects the most recently published version of the Skill. The template is saved in the code execution container and is downloaded by file ID with the Files API.